An agent at Rahul's architecture firm reads long building documents, and the spans arriving at his collector are so large that they slow his trace viewer. He has started trimming them with a script.

The Claude API can do the trimming before delivery. On a telemetry destination, registered with the beta `POST /v1/organizations/telemetry_destinations`, `traces.max_content_bytes` sets the most bytes of content that one exported span can contain. Content means model prompts and responses, and tool inputs and outputs.

```json
{"traces": {"max_content_bytes": 4096}}
```

The value can range from 1 up to the API's maximum. If Rahul asks for more than that, the error states the maximum. With `null`, or with the field left out on create, only the API's maximum applies. The cap takes effect once `content_mode` is `content`; a `metadata_only` destination just keeps the value.